**Troubleshooting account health summaries in Claude Cowork**

An account health summary in Claude Cowork rates a customer account and lists actions for the week. These entries cover drafts that fall short.

**The summary hedges and never states a status.** Offer a fixed set of answers. Asking Cowork to call the account "red, yellow, or green" makes it commit to one.

**Leadership asks why an account got its color, and the summary doesn't say.** Add "with the reason" to the request, so that the status comes with an explanation you can defend.

**The action list is too long to use.** State a number. A request for two actions to take this week yields what you'll really get done, where an open request can yield a backlog of everything that might help.

**The rating doesn't match what the support team sees.** Check whether Zendesk is connected. It is one of three connectors suggested for account tracking, along with Salesforce and Google Drive, and it is set up as a custom connector. Once it is in place, Cowork can read open and recently solved tickets and reflect them in the health call.

**The format and tone aren't yours.** Put an example you like into the working folder, which is the folder Cowork reads from. Cowork matches the example's structure and voice.

**You can't tell which parts of the draft to check first.** Append this line to the prompt:

```text
flag anything you're not confident about
```

The flagged items show where to begin your review.